One model or all of them? That question decides which Claude Models API call a program makes when it wants model metadata. Code that already holds a model ID and needs details about that model alone uses `client.models.retrieve("<model-id>")`. Code that has to survey the whole set of Claude models uses `client.models.list()`. The choice is the same in the Anthropic Python SDK and the Anthropic TypeScript SDK, because the two share these method names.

```python
one = client.models.retrieve("claude-opus-4-8")   # a single model
everything = [m for m in client.models.list()]    # all models
```